Raúl is building a chat-style front end for his company's search, and he wants failed searches to show a readable reason instead of a bare status number. He needs to know where the message sits in the response.

For real Glean, the answer depends on the endpoint and status. The Glean API reference in the enterprise-search skill (Anthropic's claude-tag-plugins repository) says Glean's structured error body is returned for `403` and `422` on `/search`. It is an object called `ErrorInfo`, shaped like this:

```json
{"errorMessages": [{"source": "...", "errorMessage": "..."}]}
```

`errorMessages` is an array, and each entry holds a `source` and an `errorMessage`. When Raúl's call to `/rest/api/v1/search` returns `403` (the credential is not configured or lacks access) or `422` (the query is invalid), he can read the text with a jq filter such as `.errorMessages[].errorMessage`. Other 4xx responses have no published body schema.